Claude Code GitLab CI/CD, a beta integration, can fix bugs on request from a comment on either an issue or a merge request (MR). A typical comment names the error and where it occurs:

```text
@claude fix the TypeError in the user dashboard component
```

Claude locates the bug, implements a fix, and then either updates the branch or opens a new MR. Comments start the job when mention-driven triggers, an optional setup step using a webhook and an event listener, are in place.